The Savri Claude Connector links Claude to Savri, a web analytics platform, and exposes 15 tools. On the reading side, those tools give Claude a user's Savri traffic data: visitors, pageviews, top pages, referrers, countries, goals and funnels. On the writing side, they let Claude create or delete conversion goals and funnels, and the user can have this done directly from chat.